Application Default Credentials are one of two things that the calling identity needs for Claude Models on Google Cloud (Anthropic managed). The other is the IAM role `roles/claude.user`, granted to that same identity on the Google Cloud project. The role, displayed as Claude User, allows reading, creating and changing workspace resources, which includes sending messages and counting tokens. The credentials must be for the identity that holds the role, whether that identity is a service account or your own Google account.